**Two namespaces, two clients: where Rust request types live**

Anthropic's Rust SDK for the Claude API (the `anthropic` crate, in beta, so a minor release can change its interface) splits message types across two modules. Types in `anthropic::types::messages` go with `client.messages()`, and types in `anthropic::types::beta::messages` go with `client.beta().messages()`.

Extended thinking, in which the response carries the model's thinking alongside its answer, belongs to the first module. `ThinkingConfigAdaptive`, `ThinkingDisplayMode`, `OutputConfig`, `EffortLevel` and `ContentBlock` are all imported from it, and the request needs neither the beta client nor `add_beta()`:

```rust
use anthropic::types::messages::{
    EffortLevel, MessageCreateParams, MessageParam, OutputConfig,
    ThinkingConfigAdaptive, ThinkingDisplayMode,
};

let client = anthropic::Client::from_env()?;
let params = MessageCreateParams::new("claude-opus-5-6", [MessageParam::user("Plan a chess opening.")], 16000)
    .thinking(ThinkingConfigAdaptive::new().display(ThinkingDisplayMode::Summarized))
    .output_config(OutputConfig::new().effort(EffortLevel::High));
let message = client.messages().create(params).await?;
```

Here `.thinking(...)` turns on adaptive thinking with a summarized display, and `.output_config(...)` asks for high effort. Models differ in which thinking and effort settings they accept.

The second module has a naming quirk. Most of its types start with `Beta`, as `BetaMessageParam` does, but its `MessageCreateParams` has no prefix. The name therefore exists in both modules, and code that calls the beta client has to take it from the beta one:

```rust
use anthropic::types::beta::messages::{BetaFallbacksParam, BetaMessageParam, MessageCreateParams};
```

Messages for that struct are built with `BetaMessageParam::user("Hello")`.

Choosing the beta module does not finish the job. A setter for a beta field, `.fallbacks(...)` for instance, leaves the beta header unset. The params also need an explicit `.add_beta("<beta-name>")` call that names the feature.